**Q: My agent's memory store has gotten messy after lots of sessions. Is there an API that will clean it up for me?**

Yes, the Claude API has Dreams for this. A dream is an asynchronous job that reads one memory store along with the transcripts of past sessions, then writes a reorganized version of that memory store. You start one with `POST /v1/dreams` (Create a Dream). The call doesn't wait for the work to finish: it hands back a dream object, which you poll until the job ends. By default the result goes into a new memory store and your original is left alone. The endpoint is in beta and needs `dreaming-2026-04-21` in the `anthropic-beta` header, and the Dreams API is in research preview, so its shapes may change.